Claude can interview a user about a gift recipient who is hard to shop for. The user reverses the usual roles and has Claude ask the questions, with a prompt such as: "I'm completely stuck on my brother-in-law. I don't know him that well and I never know what to get him. Can you interview me about him? Ask me questions that might help surface a good gift idea." The right gift sometimes emerges this way, because the questions prompt the user to think about the person differently.